**Q: Does the Anthropic PHP client have middleware for requests? And can the middleware see the options for a given attempt?**

It does, and it can. Request middleware was added to the client of the Anthropic PHP SDK in version 0.30.0, released on 2026-06-18. Version 0.35.0, released on 2026-07-01, then made it possible to pass the attempt's `RequestOptions` to middleware, and doing so is optional.

The two version numbers matter if you pin dependencies. Releases 0.30.0 through 0.34.0 include request middleware but predate the `RequestOptions` change, so middleware that needs the attempt's `RequestOptions` calls for 0.35.0 or later.